**Q: I've been told that PyTorch Lightning code has its own conversion skill in the NVIDIA FLARE plugin for Claude, separate from the plain PyTorch one. Is that so?**

Yes, Lightning has a dedicated skill. In the NVIDIA FLARE plugin on the Claude marketplace, `nvflare-convert-lightning` converts existing PyTorch Lightning training code into an NVIDIA FLARE (NVFLARE) federated job. It does this using the Lightning Client API patch, local validation, and job export. Plain or manual PyTorch training code goes through a different skill, `nvflare-convert-pytorch`, which uses Client API model exchange instead of the Lightning Client API patch. Both skills include local validation and job export.